**`inference_geo: "us"` in Claude Agent SDK cost estimates**

`inference_geo: "us"`, when it appears in a response's `usage`, causes the Claude Agent SDK to apply data residency pricing to its cost estimate. The SDK multiplies the list price of that response's tokens by 1.1. Per-request fees, such as web search, keep their normal price and are not multiplied. The behavior requires TypeScript Agent SDK v0.3.239 or later, or Python Agent SDK v0.2.144 or later. The adjusted figure is still a client-side estimate rather than authoritative billing data.